**Our bootstrap server already returns `system-openssh`. Isn't a registry value for `sshTransport` on Windows redundant?**

It covers a gap. `sshTransport` chooses which client Claude Desktop uses for SSH remote sessions. If the bootstrap server's configuration hasn't loaded yet at a given launch, the app can use its built-in SSH client instead. When your bootstrap response sets `system-openssh`, set the same value in the registry so that it applies in that case.

Keep the value in both places. An available bootstrap response replaces the registry values for `sshTransport` and `sshClientPath`, even if it leaves those keys out. A configuration that hasn't loaded is a temporary cause and doesn't keep a new host on the built-in client.